# Scenario: finding the plugins of a member who has left the organization

A sales engineer left the company last month, and her former team wants to know which plugins she kept in her personal marketplace. The Plugins API can answer this. It is available only to Claude Enterprise organizations (not to Claude Console organizations or to organizations with HIPAA readiness enabled), and it needs an Enterprise Admin API key.

The endpoint to call is `GET /v1/organizations/plugins`, which requires the `read:plugins` scope. With no filters it covers two places: the organization's marketplaces and members' personal marketplaces. Results are sorted by `created_at` descending, so the most recently created plugin comes first.

The administrator narrows the call with `owner_user_id`, set to the engineer's ID, which is prefixed `user_`. This filter keeps working after a member leaves the organization. To see only what she created during her last quarter, the administrator adds `created_at[gte]` and `created_at[lt]` as RFC 3339 timestamps. All filters are joined with AND, so a plugin must satisfy every one of them.

If the result is empty, check the ID before concluding anything. An `owner_user_id` that matches nothing in the organization produces an empty page, not an error, and `marketplace_id` behaves the same way.

A wider view comes from `owner_type`, which accepts `organization` or `user`. This Python SDK code prints the plugins of all members' personal marketplaces:

```python
client = anthropic.Anthropic()

plugins = client.organization.plugins.list(owner_type="user", limit=20)

for plugin in plugins:
    print(f"{plugin.id}: {plugin.name}")
```

The loop does not stop after 20 items, because the SDK requests further pages automatically as the iteration needs them.